**Glossary: Root-Cause Terms for a Plateaued Eval Hill-Climb**

These terms come from `/claude-api hillclimb`, a workflow that improves a Claude-powered app by repeatedly running a fixed eval, reading the failures and making a change. The *artifact* is whatever the rounds are tuning. When progress stops, each leftover failure is filed under one of five causes, and each cause has its own remedy.

**Artifact gap.** The fact that the model needed appears nowhere in the artifact, so the transcript shows it guessing or searching. Ordinary content rounds exist for this bucket, so they continue.

**Grader disagreement.** The output reads as correct, yet the grader fails it, or the prompt asks for one thing while the rubric scores another. The repair goes into the grader, followed by a re-grade of every variant.

**Harness / infra.** The case broke before the model produced anything scorable. The harness is what gets repaired.

**Structural.** The needed content is already in the artifact and the model did not reach it. This is the bucket most easily confused with an artifact gap; the deciding question is whether the fact exists in the artifact. If it does, more copies will go unread too, and the artifact should be reorganized.

**Variance.** Cases flip between pass and fail across runs of identical code by as much as the score moves from round to round. That lever has reached its noise floor. Report the best variant so far, and offer more reps (repeated runs) or a different target.

**No matching bucket.** A failure that fits none of the five stays unfiled. It suggests that the artifact may not be the bottleneck for that slice of cases, and the response is an offer to change the target.